When a Claude Enterprise team wants the same instructions and files to stay available for everyone working together, the feature that does this is Projects, whose contents persist for all people the project is shared with. An admin weighing consumption should note one trade-off against skills. A skill comes in only when needed, but the context of a project is part of every project conversation and is not loaded on demand.